The path `/mnt/memory/` holds the working copies of memory stores inside a self-hosted Claude Managed Agents sandbox (beta), and its permissions are set by you, not by Anthropic. The same assignment covers isolation. When more than one session uses the same filesystem, keeping those sessions apart from each other is the developer's responsibility. Anthropic hosts the stores, while the local directory sits in the environment that you operate.